Is it time to ask the Anthropic account team about 400 approval refusals in a workspace that has Enterprise Frontier Safeguards (EFS) on? It is when both relevant features have turned `active` and requests are still refused a few minutes afterward. If one of the two has instead remained `inactive` for a few minutes, a platform on Claude Platform applies the fix for an inactive feature. The features to check for errors like `human_review_exemption_not_approved` are named `human_review_exemption` and `storage`.